Designers who want examples of user interface (UI) and user experience (UX) design for a mobile app, a web app or a website can look for them on a reference platform. One such platform, listed in the Claude marketplace, is Mobbin. The phrase "industry standard" is applied to Mobbin by that marketplace listing, which uses it for the platform's UI and UX design references across those three product types.